**We run one service on message threads and another that resends full history. Is restoring a withdrawn wait tool handled the same in both?**

The block is the same, but the delivery differs. After a `tool_removal` block withdraws the wait tool, a `tool_addition` block with `"tool": { "type": "tool_reference", "name": "wait" }` brings it back, carried in a `system` message after the last `user` message.

For the threaded service, include the block in the continue request that sends the result. For the service that calls the Messages API without a thread, the `system` message becomes part of the history: keep it in `messages` on later requests as well. Either way, `tools` must still have the wait tool's entry.